**`skill_id` values for Anthropic-managed Skills**

`skill_id` is the field in a `container.skills` entry that picks which Agent Skill a Claude Messages API request makes available. With `type` set to `"anthropic"`, the value follows the kind of file wanted:

- `pptx`: a PowerPoint presentation
- `xlsx`: an Excel spreadsheet
- `docx`: a Word document
- `pdf`: a PDF

An entry for a Word document, for example, reads:

```json
{"type": "anthropic", "skill_id": "docx", "version": "latest"}
```

Whichever value is chosen, the code execution tool must be enabled in `tools`.